**Help-desk replies: four tickets about Claude API tracing data**

API tracing exports OpenTelemetry spans, which are records of single operations, to a telemetry destination that an organization configures.

**Ticket: "Our token chart for compactions broke."**
Your query reads the `anthropic.compaction` span. On December 16, 2026, API tracing began covering compactions in Claude Managed Agents sessions, and a compaction's model and token usage were put on the spans for its model requests. Change the query to read those spans.

**Ticket: "Prompt text from our chat completions traffic is reaching the collector."**
Check whether the destination is set to Full content, the setting that includes prompts and responses. Tracing was extended on December 15, 2026 to the OpenAI-compatible endpoint, `POST /v1/chat/completions`, so a Full content destination started to receive the prompts and responses of those requests too.

**Ticket: "We see spans that we don't recognize."**
Three kinds of work gained spans within two days. On December 15, 2026, requests to the OpenAI-compatible endpoint got `anthropic.chat.completions.create`, and the requests and notifications that the API sends to your MCP servers got an MCP client span. On December 16, each call from the advisor tool to its model got an `anthropic.model_request` span that carries the advisor's model and token usage.

**Ticket: "New Activity Feed entries show a shorter destination URL than old ones."**
That difference is intended. After a change on December 16, 2026, the Compliance API Activity Feed stored only the scheme, host, and any port for `platform_telemetry_destination_created` and `platform_telemetry_destination_updated` activities, for example `https://collector.example.com`. Entries recorded earlier kept the whole URL, so a script that matches old entries against new ones should compare only scheme, host, and port.